**Which refusal arrives when every attempt is declined?**

The last one. A Claude Messages API request can be declined by the requested model, forwarded unchanged by the API to a fallback model, and declined again. In that case the refusal delivered to the app is the final refusal in the sequence. Apps therefore still need to handle a `stop_reason` of `refusal`. The forwarding step is server-side fallback, a beta feature set up with the `fallbacks` field and the `server-side-fallback-2026-07-01` beta.